**I lost my Terraform state, and the EFS bucket already exists in my account. New name needed?**

No, keep the name. If your own AWS account holds the bucket from an earlier apply of the setup for Enterprise Frontier Safeguards (EFS, in beta) customer-owned storage, either restore the folder's state or run `terraform import`.

A simpler case is a first apply that fails partway through. Run the same apply again, and it creates whatever is missing.

A new bucket name comes into play when a different AWS account already owns the name you entered. Then Terraform creates nothing and retrying won't help, so delete the storage destination in the Claude Console and connect a new one under another name.